**I'm new to GraphQL. Is there somewhere I can try out Zoom queries and see what fields exist before I write any code?**

Yes, the Zoom GraphQL Playground at https://nws.zoom.us/graphql/playground, though it requires beta access. The partner-built Zoom plugin's GraphQL reference lists what it provides: an interactive query editor, auto-complete and syntax highlighting, query history, embedded documentation, and a schema explorer. The schema is the typed description of the data that the API offers, so the explorer is the tool for finding out which fields you can request. The beta signup for the Zoom GraphQL API is at https://beta.zoom.us/key/GRAPHQL.